OpenTelemetry logging, available for Cowork and Claude Code as an alternative to the Claude Enterprise Compliance API session endpoints, records user prompts and assistant responses subject to content-capture settings. Its tool detail is thinner: tool inputs arrive as truncated summaries, tool results as metadata such as size and success, and files as paths. Claude Code adds an optional, size-capped setting through which it can also capture tool result content and file contents.